**Admin API limit: Claude Enterprise admins**

The Admin API gives Claude Enterprise (claude.ai) organizations endpoints for members and invites, called with an Enterprise Admin API key, but it cannot remove organization admins there. To take an admin out of an Enterprise organization, use claude.ai organization settings at https://claude.ai/admin-settings. Claude Console organizations differ, since their admins can be removed through the API with the right credential, apart from a few organizations where the request returns a 400 error.